**How does the Claude computer toolset enter text into a field, say a search phrase?**

It uses the `type` tool. In the Claude API's beta Messages reference, `type` is the computer toolset member that types a string of text on the keyboard. Its input type is `BetaComputerTypeInput`, which has a single string field, `text`, holding the text to type:

```json
{ "text": "quarterly report" }
```

One naming detail is worth watching. In the `tool_use` block that carries this call, the field `type` has the value `"tool_use"`, while the tool's own name appears as `name: "type"`.